**Decision guide: which data path the ad-manager skill takes**

These cases show what the ad-manager skill in Anthropic's Small Business plugin tells Claude to do when it needs ad numbers.

**The owner runs Google Ads.** No native connector exists for it. Claude offers, once, a Zapier connection built with `build-connector`, which provides whatever the connected Zapier actions expose. A platform without a native connector is never called directly; it runs through a built Zapier connection or a CSV.

**No connection exists.** Claude asks for a CSV export, which the skill regards as the common, default path. A Google Ads owner opens Campaigns, sets the date range to last 30 days, clicks the download icon and chooses CSV. A TikTok owner opens Ads Manager, goes to the Campaign tab, and uses Export for the last 30 days.

**The question concerns trend.** Claude requests 90 days in addition, since 30 days shows where things stand and 90 shows the direction of movement.

**A TikTok call or a Zapier action fails.** Claude neither retries in a loop nor stalls. It says the path is not available, moves to the export path, and keeps going.

**The account has no pixel and no conversion event.** With no conversion tracking, clicks are the only signal. Cost per click can be compared across campaigns, but that reveals only which creative got attention, not what the ads produced. Fixing tracking is the first recommendation, ahead of any budget change, because every later recommendation otherwise rests on nothing.